**A colleague said agent memory works under zero data retention as long as you prune old memories. True?**

No. Managed Agents memory stores, the beta feature that preserves an agent's information across sessions, are listed as not eligible for zero data retention (ZDR). The only stated exception is self-hosted Managed Agents under Legacy ZDR, and pruning memories isn't part of it. A workload that requires ZDR and falls outside that exception can't rely on memory stores.

Sessions are stateful resources as well, and their transcripts persist until you delete them.

One platform limit matters if you're looking at the exception. On Claude Platform on AWS and on Claude Models on Google Cloud (Anthropic managed), sessions on self-hosted environments can't use memory stores at all.